At 30-50 pages and 10,000-15,000 words, with 12-20 comprehensive tables and 25-35 figures, an initiation report is much the larger of two equity research formats. An earnings update is kept to 8-12 pages and 3,000-5,000 words, and it carries only 1-3 summary tables and 8-12 figures. These figures come from earnings-analysis, the skill in the earnings-reviewer plugin of anthropics/financial-services that produces earnings updates.